**Headline results for Pensive with Claude?**

Anthropic's case study on Pensive, a company that builds AI teaching assistants for universities on Claude, reported results for both instructors and students. On the grading side, time spent grading was cut in half, and the feedback cycle became 60x faster, with grading done in minutes instead of days. For students, midterm scores rose 7%, a figure that applies to large introductory computer science courses. Student questions during discussion sections increased 5x.